**The Plan subagent in Claude Code**

Plan is a built-in Claude Code subagent, a planning agent that Claude can use during plan mode to design an implementation. Its tools include Bash and MCP tools and exclude Edit, Write, and NotebookEdit. Plan inherits its model from the parent conversation, unless you set `CLAUDE_CODE_SUBAGENT_MODEL` and force that model onto every subagent.